**One cURL request to inspect an EKS exchange**

Seeing the raw result of Workload Identity Federation from an EKS pod takes six JSON fields and one header. The body carries the grant type, the pod's projected token, and the IDs of the federation rule, organization, service account and workspace. With `content-type: application/json` set, it is posted from within the pod to the Claude API endpoint `https://api.anthropic.com/v1/oauth/token`.

```bash
JWT=$(cat "$ANTHROPIC_IDENTITY_TOKEN_FILE")

curl -sS https://api.anthropic.com/v1/oauth/token \
  -H "content-type: application/json" \
  -d @- <<JSON
{
  "grant_type": "urn:ietf:params:oauth:grant-type:jwt-bearer",
  "assertion": "$JWT",
  "federation_rule_id": "$ANTHROPIC_FEDERATION_RULE_ID",
  "organization_id": "$ANTHROPIC_ORGANIZATION_ID",
  "service_account_id": "$ANTHROPIC_SERVICE_ACCOUNT_ID",
  "workspace_id": "$ANTHROPIC_WORKSPACE_ID"
}
JSON
```